The Instagram Insights – Automations.app plugin in the Claude marketplace is made up of nine skills, which its listing describes as read-only and intended for reporting and experiments. The skills draw on two kinds of input: authorized exports, or data that is already available in the user's host. Among the skills named in the listing are `instagram-insights-audit`, `instagram-audience-growth` and `instagram-content-experiments`.